A Kubernetes dashboard team wants an agent to compile their Go backend with the network restricted. Their dependencies come from `k8s.io`, `golang.org` and `github.com`, and they wonder whether each of those needs special setup.

In a Claude Managed Agents (beta) cloud environment with `limited` networking, setting `allow_package_managers` to `true` lets the sandbox reach `proxy.golang.org` and `sum.golang.org`, Go's module and checksum services. These two fully serve most modules whose host is a well-known public one, and `github.com`, `golang.org` and `k8s.io` are examples. Most of the team's dependencies fall in that group.

Anthropic maintains the list of module hosts that get this full service. The environment's `allowed_hosts` field, which names hosts the sandbox can reach, does not change that list. Adding `go.example.com` there will not make the two Go services fully serve modules from it.